**Which flag of `ant beta:worker poll` registers an extra tool? I've written a `run_tests` tool and can't see where to plug it in.**

You can't plug it into the CLI worker. For self-hosted Claude Managed Agents environments, the `ant` CLI worker has a fixed toolset of `bash`, `read`, `write`, `edit`, `glob` and `grep`. Custom tools call for the SDK worker.

The SDK's `EnvironmentWorker` also starts with the built-in toolset by default, so adding or replacing tools happens one level lower. Build an `AgentToolContext(workdir=, client=, session_id=)`, hand it to `beta_agent_toolset(env)` in Python or `betaAgentToolset(env)` in TypeScript, and pass the resulting tools to the lower-level `tool_runner()`. One warning for `run_tests`: upgrade the SDK that serves a custom tool before you set `auto` or `always_ask` on it.